Choosing a model for her hardware team, an engineering director named Sunita asks which Claude version first received training aimed at writing chip support circuits. Anthropic's December 12, 2025 article names it. Anthropic worked with Diode Computers, which designs and manufactures custom circuit boards with AI, to introduce improvements into the training of Claude Sonnet 4.5 and subsequent Claude models. The goal was for those models to better auto-generate reference designs for circuit boards, the schematics that show which components a chip needs. Anthropic points to two things that were in place for this work: a well-defined task, in which a chip's documentation is turned into a full design, and clear criteria for judging success and failure on it.